**Why do Ruby examples for Claude's tool runner define two classes per tool? Which part goes where?**

One class describes the input and the other describes the tool. In the Ruby SDK's beta tool runner, an `Anthropic::BaseModel` subclass declares fields with `required` or `optional`, each with a type and a `doc:` string, as in `required :a, Integer, doc: "First number"`. An `Anthropic::BaseTool` subclass supplies the description through `doc`, points to the input class through `input_schema`, and implements `call(input)`.

```ruby
class GetWeatherInput < Anthropic::BaseModel
  required :location, String, doc: "The city and state, e.g. San Francisco, CA"
  optional :unit, Anthropic::InputSchema::EnumOf["celsius", "fahrenheit"],
           doc: "Temperature unit"
end

class GetWeather < Anthropic::BaseTool
  doc "Get the current weather in a given location"
  input_schema GetWeatherInput

  def call(input)
    JSON.generate({temperature: "20°C", condition: "Sunny"})
  end
end
```

The SDK converts these declarations to JSON schema automatically.